**A repository where extra working copies don't fit**

Fatima leads a game project whose build setup only works from the main checkout. Each time a teammate runs `claude --bg`, the edits go to another directory under `.claude/worktrees/`, and someone carries them back by hand.

That directory is a git worktree, which Claude Code uses to isolate the file edits of background sessions. For a repository where git worktrees are impractical, the `worktree.bgIsolation` setting turns the isolation off. Fatima adds it with the value `"none"` to the project's `.claude/settings.json`:

```json
{
  "worktree": {
    "bgIsolation": "none"
  }
}
```

Background sessions in that project then edit the working copy directly and do not move into a worktree first. The separation that gave each parallel session its own place to write no longer applies there.